**`shown_at_sign_in` is false for one of our IdP connections. So nobody can log in with it, correct?**

Not correct. In the `identity_providers` setting that the Compliance API returns from `GET /v1/compliance/organizations/{organization_id}/settings`, `shown_at_sign_in` reports whether the sign-in page lists that identity provider (IdP) connection while its single sign-on is enabled. A false value means the connection is left off the page, but people can still get in by beginning at the identity provider itself.

To see whether single sign-on through the connection is turned on, read `sso_enabled` in the same entry. Only API keys that are not restricted to a single organization receive `identity_providers`.